Risk & Scenario Analysis in the portfolio-rebalance-review drift-analysis template (Anthropic's Claude for Financial Advisors plugin) has three parts, each of which can be omitted on its own. Volatility & risk drivers gives relative risk as the active leg the analytics platform returned, never as two volatilities subtracted. Stress test impact lists scenarios worst first, each as a fraction and in currency; these are hypothetical shocks on current holdings, not a forecast. Allocation vs. closest model shows the platform's nearest match with name, equity split, risk profile and link, and is not a judgment that the household's split is right.